A sales-training coordinator asks her developer for a timeline of each Zoom practice call: who held the floor, when slides went up or came down, and when the call ended.

Event callbacks on the client of the `@zoom/rtms` SDK, which receives Zoom RTMS media, report these moments. The SDK Quickstart in the partner-built Zoom plugin (anthropics/knowledge-work-plugins repository) shows five. `onJoinConfirm(reason)` confirms the join. `onParticipantEvent(event, timestamp, participants)` passes a list of participants. `onActiveSpeakerEvent(timestamp, userId, userName)` fires when the active speaker changes. `onSharingEvent(event, timestamp, userId, userName)` reports screen sharing starting or stopping. `onLeave(reason)` marks the session's end. The developer registers them before `client.join(payload)`:

```javascript
client.onParticipantEvent((event, timestamp, participants) => {
  participants.forEach(p => {
    console.log(`Participant ${event}: ${p.userName}`);
  });
});

client.onActiveSpeakerEvent((timestamp, userId, userName) => {
  console.log(`Active speaker: ${userName}`);
});

client.onSharingEvent((event, timestamp, userId, userName) => {
  console.log(`Sharing ${event}: ${userName}`);
});
```